An inconclusive daily check is one in which Anthropic's once-a-day check of a customer-owned bucket for Enterprise Frontier Safeguards (beta) reaches no result. In that case two things remain as they were: the bucket's status and its last-checked time. They stay unchanged even if the bucket has stopped working, so the status can look fine for a broken bucket.